**I assumed that rotating our MCP tunnel's Beta token would leave the running clients alone. Is that right?**

No. For a research preview MCP tunnel in Claude Enterprise, rotating the **Beta token** shown on the tunnel's page disconnects the tunnel clients that use that token. Tell the engineer who runs the tunnel stack that those clients will drop when the Owner rotates it.

If the reason for rotating is a possible leak, you can't avoid the disconnection by revoking instead, because the Beta token has no **Revoke** option. Rotation by an Owner or Primary Owner is the prescribed response to exposure, together with contacting your Anthropic account team.